# Worked example: a bench scientist refines her Claude benchmark

Maya is a bench biologist with no AI experience, which places her within the audience of the Claude Academy course "AI Fluency for Scientists (beta)". The course serves working life scientists in bench, computational or clinical roles. In one exercise, Claude has drafted a five-item benchmark for her work. Each item has a made-up input and a statement of what a passing answer looks like.

**Feedback.** Maya imagines that a labmate proposed the five items and asks three questions: which ones don't matter, which are too easy, and where is "what good looks like" wrong? She tells Claude that item 1 tests something she doesn't care about, that item 2 is too easy, and that the passing answer for item 4 is wrong. Then she reads what Claude changes.

**Real material.** This step is optional, but real inputs make the results mean more. Maya could replace one input or all five, and she chooses item 3. Because the text will be saved in the skill that holds the benchmark, she uses only what her sharing rules allow, the rules she set earlier in the course for what she gives an AI. In the same chat she writes:

```text
Replace the input for item 3 with this real one, and update what a passing answer looks like:

[her paragraph, pasted as text]
```

**Check.** After Claude saves the benchmark as a skill, Maya reads it. Four inputs appear in full, while item 5 is merely described. She asks Claude to write that input out and save the skill again.